A "replay this run" button is the next feature for a tool that drafts trivia questions for pub quiz hosts. The developer's first plan was a database table that records every message arriving from the agent, purely so that the run could be shown again later.

Claude Managed Agents, the beta harness that runs the quiz agent, already holds that record. Everything exchanged between the application and the agent, including user turns, tool results and status updates, travels as events. The Managed Agents service keeps each session's event history, and the application can fetch it in full.

The replay button can therefore fetch the history of the chosen session and display it, while the live view keeps reading the server-sent events (SSE) stream. Session transcripts persist until you delete them, so the tool should keep any session that a host may want to replay.